Three different spellings bring up the interactive plugin panel in a running Claude Code session. The main one is `/plugin`. The plural form `/plugins` leads to that identical panel, and so does `/marketplace`, which shares its name with the catalogs that Claude Code installs plugins from. None of the three returns `Unknown command` in a session.